**Too many approvals during a folder cleanup**

While reorganizing a documentation site with Claude Code, a technical writer named Tomás grows tired of confirming each edit, each new folder, and each moved file. He trusts Claude with that kind of housekeeping, yet he still wants a say before anything else runs.

Auto-accept mode matches that split. It is a Claude Code permission mode, meaning a setting for how much oversight you keep, and he reaches it by cycling with Shift + Tab. In Auto-accept mode, file edits go through without asking, and so do common filesystem commands such as `mkdir`, `mv`, and `rm`. Other commands still wait for his permission. Tomás should note that `rm` is among the automatically approved commands, so Claude can run it in this mode without stopping to ask.